For a workshop on automated code review, an instructor named Elias needs a short sample showing how a regulation can be turned into items that a reviewer checks in code.

The documentation for the Claude Code Security Reviewer Action, a GitHub Action that uses Claude to find vulnerabilities in code changes, has one. Its compliance-focused example of a custom category, meaning an extra group of checks added to the default scan, is "GDPR Compliance":

```
**GDPR Compliance:**
- Personal data processing without consent mechanisms
- Missing data retention limits
- Lack of data portability APIs
```

The three bullets cover personal data processed without consent mechanisms, data retention limits that are missing, and the absence of data portability APIs. Elias can show his class that the block follows the standard layout, a bold header with bulleted checks, and that such a block is saved in a text file whose path goes to the `custom-security-scan-instructions` input.